To stop one workspace's spans from reaching a telemetry destination that is set to `include`, delete the workspace from that destination's list. Being on an `include` list is what sends a workspace's spans to the destination, so leaving the list ends the flow. In the Claude API, the beta Remove a Telemetry Destination Workspace endpoint performs this step. Check the list type before calling it, because removal from an `exclude` list starts the spans instead.